**What Update User Profile returns**

Update User Profile, the Claude API endpoint at `POST /v1/user_profiles/{user_profile_id}`, returns a `UserProfile` object, the record of an entity that a platform serves. Its `type` is `"user_profile"`. Alongside `type`, the example 200 response includes these top-level fields:

- `id`
- `access_type`
- `created_at` and `updated_at`
- `enforcement_actions` and `enforcement_status`
- `external_user_details`
- `metadata`
- `name`
- `programs`